# Comparison: Headers and Tags for Each Destination in a Claude for Office Bootstrap Response

The Claude for Office add-in talks to several kinds of server, and the per-user JSON returned by an admin-hosted bootstrap endpoint configures each differently. The rules below come from the `bootstrap` command of Anthropic's claude-for-msft-365-install plugin.

| Destination | Key | Format |
|---|---|---|
| LLM gateway (`gateway_url`) | `inference_headers` | JSON object |
| An MCP server | `headers` in an `mcp_servers` entry | JSON object, values interpolated |
| OpenTelemetry collector | `otlp_headers` | `key1=value1,key2=value2` string |
| Skill download (`url` in `skills`) | None | No auth headers added |

`inference_headers`, such as `{ "x-application-id": "app123" }`, ride on every gateway request as opaque pass-through values, typically accounting tags for cost allocation. Direct cloud connections ignore them. They cannot override credentials: `Authorization`, `x-api-key`, `Content-Type`, `Host`, `Content-Length`, `User-Agent`, `Cookie` and any `anthropic-*`, `x-amz-*` or `x-goog-*` header are reserved and dropped.

An MCP server entry pairs an interpolated `url` with a display `label`, and its optional `headers` go out on every request to that server. A value like `"Bearer {{gateway_token}}"` carries a per-user token without the bootstrap endpoint ever seeing it.

For telemetry, the add-in appends `/v1/traces` to the base HTTPS URL in `otlp_endpoint` and posts OTLP/HTTP; that collector must allow CORS from the add-in origin. Tags that a collector needs for routing or attribution belong in `otlp_resource_attributes`, which follows the `OTEL_RESOURCE_ATTRIBUTES` format and is merged into the OpenTelemetry Resource on every span.

A skill's `url` is a presigned S3, GCS or Azure SAS link fetched with a bare GET, so its auth must be baked into the signature.